`owner_type` and `owner_user_id` filter `GET /v1/organizations/plugins` by ownership in the Plugins API for Claude Enterprise organizations. The first takes `organization` or `user`. The second takes an ID prefixed `user_` and finds that member's plugins, including after the member leaves the organization. Both combine using AND with `marketplace_id` and the `created_at` date filters, so a plugin must match every filter supplied. An `owner_user_id` or `marketplace_id` matching nothing in your organization produces an empty page, not an error.